Tap-mode voice dictation in Claude Code got longer limits in version 2.1.332 (November 25, 2026). The microphone stays on until 60 seconds pass without new words or until 10 minutes elapse, up from 15 seconds and 2 minutes. At that point the text is kept unsent, and the next tap adds to it. Voice dictation in the VS Code extension received the same limits, stopping by itself after 60 seconds without recognized speech or 10 minutes.